**Q: I'm trying to build my Zoom SDK sample from git bash on Windows, and MSBuild doesn't seem to get my `/p:` switches. What am I doing wrong?**

A: Git bash interprets a single `/p` as a path. The Zoom plugin's Windows build-errors guide, in Anthropic's knowledge-work-plugins repository, says to write switches with a double slash, `//p:` in place of `/p:`, and to give the location of MSBuild.exe as a unix-style path with forward slashes. Its invocation pattern is:

```bash
"/c/Program Files (x86)/Microsoft Visual Studio/2022/BuildTools/MSBuild/Current/Bin/MSBuild.exe" \
  "C:\tempsdk\zoom-windows-sdk-sample\ZoomSDKSample.vcxproj" \
  //p:Configuration=Release //p:Platform=x64
```

The executable path begins with `/c/` rather than `C:\`, and both property switches carry the doubled slash.